One million output tokens count as $10 USD and one million input tokens count as $2 USD, so an output token costs five times as much as an input token. A request with 100,000 input tokens and 10,000 output tokens at those rates comes to $0.20 plus $0.10, or $0.30 USD. These are the rates Anthropic applied to Claude Sonnet 5 when pricing that model's results in its Claude Platform benchmarks on cost and intelligence.